**Worked Example: A Developer Session with SAP HANA CLI in Claude Code**

Suppose a developer has installed the SAP HANA CLI plugin for Claude Code and connected it to an SAP HANA database. From that point the developer asks Claude in natural language. The quoted requests below come from the examples in the plugin's marketplace listing.

The session opens with orientation: "What tables exist in my HANA database?" Listing tables is schema exploration, the category that also lists views, procedures, functions and schemas. To see a table's columns, the developer relies on object inspection, which examines view definitions and procedure parameters too.

Next comes the data itself: "Profile data quality for the ORDERS table". Data quality profiling is one of the plugin's data tools, alongside validation. A second request, "Export the PRODUCTS table to CSV", draws on the same category, whose import and export formats are CSV, Excel and JSON.

The developer then checks two environments against each other with "Compare schemas between DEV and PROD".

For the last step the developer asks, "Generate a CDS entity definition for my table". CDS generation is among the plugin's developer tools, together with code templates, test data and HDI container management.

The listing's remaining examples concern operations and security. They ask Claude to show the most expensive SQL statements, to list all user privileges and run a security audit, and to check system health and memory usage.